The Core Structure in `system-prompt-design.md`, a reference in the agent-development skill of Anthropic's plugin-dev toolkit for Claude Code, is a layout that the guide says every agent system prompt should follow. It opens with a line naming the role and domain, then continues through five bold headings. With the placeholder items under each heading removed, the skeleton reads:

```markdown
You are [specific role] specializing in [specific domain].

**Your Core Responsibilities:**

**[Task Name] Process:**

**Quality Standards:**

**Output Format:**

**Edge Cases:**
```